**Questions and Answers: Who May Use a Cyber Verification Program Grant?**

*Our analysts rotate through shifts. Can they share one seat?*
No. At every access level of Anthropic's Cyber Verification Program, each Approved User (a person approved to use the grant) must sign in as themselves. Sign-ins, seats, sessions, and workload identities cannot be shared.

*Does that restrict how large our team can be?*
Under Defense Access there is no default limit on the number of Approved Users, so a cap does not force anyone to share. Red Team Access differs: its Granted Workspace, the workspace the grant covers, is limited to 25 Approved Users, and additional seats can be requested in writing.

*Can we use a browser extension or proxy tool that lets colleagues work through a session?*
Such tools are not permitted when they expose a session to people who are not explicitly Approved Users meeting all the program's security requirements.

*May an administrator switch off user profiles on the workspace?*
User profiles must remain enabled on the Granted Workspace. They allow requests to be attributed to a named user or workload identity.

*I hold a grant personally. Can a collaborator help using my access?*
No. When an individual holds the grant, that individual is the only person who may use it. Shared sign-ins or sessions are not permitted, and neither are extensions or proxy tools that expose the session to anyone else.

*Can I apply for Red Team Access as an individual?*
Individuals are eligible for Defense Access only. They follow a dedicated set of rules, plus three of the All Access Levels requirements: Incident Reporting, Cooperation, and Ongoing Review.